**Q: A colleague told me that for storage, Anthropic's clinical-trial-protocol skill only fills in a temperature. That seems thin. Is it accurate?**

No, temperature is one item among several. For storage in protocol Section 6.3, the skill in the anthropics/healthcare repository tells Claude to specify a temperature range, with the examples "Store at 2-8°C", "Room temperature 20-25°C" and "Frozen -20°C". It also asks for light protection if the product is light-sensitive, humidity considerations, the storage location, shelf life, beyond-use dating after reconstitution, and stability data supporting the storage conditions.

A further part of Section 6.3, on expiration and stability, covers checking expiration before dispensing, the window for use after preparation, and procedures for temperature excursions, meaning cases where storage conditions are breached.